**With our org's MCP connector switched off, can I get around the block by starting a session with no MCP servers and attaching one afterward?**

That route is closed too. While an admin has the MCP connector turned off in the Claude Console, three operations fail in Claude Managed Agents (beta):

- creating a session whose agent has Model Context Protocol (MCP) servers,
- updating a session to add an MCP server, which is the step your workaround needs,
- validating an MCP OAuth credential stored in a vault.

Sessions that existed beforehand go on running without MCP tools and emit an `mcp_connection_failed_error` for each server when a turn begins. Amazon Bedrock doesn't have this Console setting.